**A teammate only took a quiz, no lessons, and Claude Academy shows `in_progress`. I expected `enrolled`. Where's the line?**

A quiz is enough. In the Admin API's Claude Academy enrollments, a `status.type` of `in_progress` means that the member started a lesson or took a quiz, and either action qualifies. `enrolled` means that they enrolled and have done neither on Claude Academy. `withdrawn` means that they withdrew from the course, and `completed`, which is final, means that they completed it.

This list may grow, because Anthropic can add statuses. Write your code so that any `status.type` it doesn't recognize counts as not completed.